In a hurry, a solo in-house lawyer at a software company answers most of the opening questions about a letter to a former contractor but leaves blank who will sign it, assuming the usual person will be filled in.

That is not how the demand-intake skill works. This skill, part of the litigation-legal plugin in Anthropic's claude-for-legal repository, tells Claude to ask a "Posture for this matter" step first, before the core questions. It covers tone, response window, marking and signer, because demand-letter tone and terms are case-by-case rather than a practice default.

The answers are recorded in the intake under a `## Posture` section placed before `## Parties`, and they govern the rest of the intake and the downstream draft. If any is left blank, Claude is to ask again instead of falling back to a practice-level default.